**The Artifact tool in Claude Code: reading someone else's artifact**

The Artifact tool in Claude Code can read an artifact written by another person and summarize it. Version 2.1.265 (September 8, 2026) improved that read. The summary began treating the page as untrusted content. Instructions embedded in the page are flagged in the summary rather than relayed. The improvement applied to artifacts that someone else wrote.